Do you have a registered OIDC issuer, the permission to manage federation rules, and a rule scoped to `workspace:manage_tunnels`? With those three, an MCP tunnel stack on Claude Platform (research preview) can handle its Tunnels API credentials itself. It obtains short-lived API tokens from your identity provider, retrieves the tunnel token, and creates and registers a certificate authority (CA) certificate. This approach, enabled by setting up Workload Identity Federation at tunnel creation, is called programmatic access and is the recommended choice.